The report-pack skill of Anthropic's Small Business plugin gives no special status to a tool added through `build-connector`, the skill offered for tools that aren't connected or listed. Once the connection exists, the tool joins report-pack like any other optional connector. It also falls under the same approval gates, the points at which the owner has to confirm before Claude proceeds.